**Finding a tool name in the Navan plugin for Claude: a lookup guide by subject**

According to its marketplace listing, the Navan plugin lets a user book and manage travel via Claude, and also query and analyze transactions, reimbursements, cards, receipts, policies, bookings and more. The guide below starts from a subject and points to the listed tool names that mention it.

**If the subject is a transaction at the admin level,** the matching names are `expense___admin_searchTransactions`, `expense___admin_getTransactionDetails`, `expense___admin_getTransactionActivity` and `expense___admin_updateTransaction`.

**If the subject is the receipt on a transaction,** two admin names apply: `expense___admin_getTransactionReceiptDownloadUrl` and `expense___admin_getTransactionReceiptOcr`.

**If the subject is a card,** the Navan listing distinguishes three objects by name, and each one has a search tool and a read tool:

- For a card, look to `expense___admin_searchCards` and `expense___admin_readCard`.
- For a purchase card, look to `expense___admin_searchPurchaseCards` and `expense___admin_readPurchaseCard`.
- For a purchase card request, look to `expense___admin_searchPurchaseCardRequests` and `expense___admin_readPurchaseCardRequest`.

**If the subject is an HR attribute,** leave the expense prefixes and look under `company___user_`. The Navan plugin lists two tools there, `company___user_getHrAttributes` and `company___user_getHrAttributeValues`.

The verb after the prefix helps to narrow the search. The card tools use "search" and "read", the two HR tools use "get", and the admin transaction tools use "search", "get" and "update". The listing gives these tools by name only, so the names are the basis for every match in this guide.